`startSession()` in the Zoom plugin's Cobrowse SDK example returns a session object, and that object's `session.pin` value is displayed to the customer. The example shows it with a browser alert:

```javascript
const session = await cobrowse.startSession();

// Display PIN to customer
alert(`Your session PIN: ${session.pin}`);
```

The same PIN goes into the URL that the agent uses to join the collaborative browsing session, `https://cobrowse.zoom.us/agent?pin={PIN}`.